**Value forms for `filter[]` on Get Chat Project Usage**

`filter[]` on the Claude API's beta Get Chat Project Usage endpoint (`GET /v1/organizations/analytics/apps/chat/projects`, Claude Enterprise, `read:analytics` scope) expects a specific id form per dimension. `project_id` takes a tagged project id, `claude_proj_...`, and `user_id` takes a tagged user id, `user_...`. `rbac_group_id` takes the tagged id `rbac_group_...`, as emitted in responses and by the spend-limits API, or a bare group UUID. The group filter uses time-of-usage attribution: it matches users who held the group at any point during each covered UTC day.

```
filter[]=project_id:claude_proj_...
filter[]=user_id:user_...
filter[]=rbac_group_id:rbac_group_...
```